**`sandbox_egress_restricted` in the Anthropic C# SDK**

`sandbox_egress_restricted` is an Admin API error that the Anthropic C# SDK added in two steps. Version 13.7.0 (2026-11-09) added it to the Admin API write methods, and version 13.11.0 (2026-11-19) added it to the Admin API plugin methods. Separately, 13.11.0 extended the SDK's Admin API coverage with Claude Code managed settings.